**Task cost that grows with the square of turn count**

An agent's bill doesn't rise in step with its number of turns; on Claude Platform it climbs with approximately the square of that number. By default the full conversation so far, including system prompt, tool definitions and every prior turn, goes out again on each request. This repetition is why prompt caching is the first cost lever to turn on, and it was usually the biggest one Anthropic measured.